**`thinking-binding-controls-2026-08-01`: what it unlocks and where**

`thinking-binding-controls-2026-08-01` is a beta, sent in the `anthropic-beta` header, that makes `thinking.block_binding.prefix_mismatch_behavior` an accepted field. That field controls the handling of thinking blocks whose conversation history changed. A request that includes it but omits the header gets a 400 whose message ends:

```
block_binding: Extra inputs are not permitted
```

The beta is available on four platforms: the Claude API, Claude Platform on AWS, Bedrock and Vertex. Its availability on Foundry is unconfirmed.